Typing `/claude-api latency-optimize` starts the claude-api skill's workflow for cutting time per completed task in an application built on the Claude API. Anything written after the subcommand, such as a path, a change to try, a target or a question, is taken as the request. The workflow calls a change a win only when the project's eval shows that quality held and a measurement shows that the wait fell on that workload. Reducing spend belongs to a sibling workflow in the same skill, `cost-optimize`.